**If a plugin appears in the Claude Code community marketplace, it must be safe, right? I figured that's the same as the official one.**

The two marketplaces are separate, and a listing is not a guarantee of safety. A plugin reaches the community marketplace because its author sent it to Anthropic. The official marketplace is curated on its own separate track. Being listed is not the same as being trusted, and a Claude Code plugin runs code on your machine with your privileges. Install plugins and add marketplaces only from sources you truly trust, and look at what a plugin actually does before you turn it on.